A team that wants Claude to review its GitHub pull requests, with results posted on the pull request itself, can have its Claude organization enable a managed service for a set of repositories. In each covered repository, Claude leaves inline comments, writes a summary in the review body, and reports through a check run called **Claude Code Review**. This service is named Code Review, and it begins reviewing a repository's pull requests once the organization has turned it on there.